**Will my team have to upload our playbooks by hand to use the legal artifacts in Claude?**

Not if you use connectors, which bring material from other systems into Claude. Anthropic says its legal artifacts, the interactive tools in the Claude for Legal gallery, work best when they're connected to the systems legal teams already use. Legal professionals can ask Claude to tailor an artifact to their team and use connectors to bring in their playbooks or research sources, so nobody has to upload documents manually.

As of October 28, 2026, Anthropic had added more than 60 legal connectors since launching Claude for Legal. They include Bloomberg Law, Filevine, Ivo, Legora, and Patlytics, and Anthropic's legal directory has the complete list.